**Claude Code `distinct_session_count` in List User Activity**

`claude_code_metrics.core_metrics.distinct_session_count` is a number or null that reports how many distinct Claude Code sessions took place. It is returned by List User Activity (`GET /v1/organizations/analytics/users`), a beta Claude API endpoint for Claude Enterprise plans that needs an API key with the `read:analytics` scope. On aggregated rows and in date-range mode (a request with `starting_date`), the value is the sum of per-day distinct counts. A session essentially never spans a UTC day, so that sum is in practice the true distinct count.